Camille Ogunbanjo administers Claude for a research institute, and a microbiology group has asked her to enable a plugin for browsing proteins from public genomes. Her organization uses IP allowlisting, and she wants to know whether that matters before approving the request.

It does. The plugin, mgdb (metagenomic database), doesn't accept sign-ins from several kinds of accounts: Claude Console accounts, K-12 schools and Claude for Teachers accounts. It also refuses organizations with the HIPAA-ready configuration, zero data retention, customer-managed encryption keys, Access Transparency, IP allowlisting or other special data-handling terms. The mgdb listing says that admins of these organizations shouldn't add it. Since IP allowlisting is on that list, Camille declines the request and tells the group that their sign-ins would not be accepted.